While reading her organization's activity export, an operations analyst finds an agent update that seems to change nothing: no new name, no new prompt, only one odd entry. She nearly writes a rule to discard such records as noise.

The record is meaningful. The Compliance API (`GET /v1/compliance/activities`) emits `ccr_agent_updated` with `updated_fields` holding only `["is_virtual"]` when an auto-provisioned Claude Code agent is promoted to a configured one. Two things can trigger that promotion: an update request that targets the agent, or binding an agent proxy profile to it.

```json
{
  "type": "ccr_agent_updated",
  "agent_id": "cagt_01HX...",
  "updated_fields": ["is_virtual"]
}
```

Whenever "is_virtual" appears in `updated_fields`, the update was the first administrator action on that auto-provisioned agent. It is a durable state change even if no other field was supplied, so the analyst keeps these records.